**Q: I assumed that as soon as an owner names a tool without a built-in connector, the Small Business plugin kicks off `build-connector` automatically. Is that how it's meant to work?**

It isn't. In Anthropic's Small Business plugin, the example file for the `smb-onboard` onboarding skill has Branch C pass criteria for tools that connect through Zapier, and they require Claude to run the `build-connector` skill only after the owner chooses it, never by default. The criteria also fix an order: Claude checks the native connector directory before offering Zapier, per `build-connector`'s own Step 2. In the sample, Claude offers Priya either ServiceTrade now or Google Calendar first, and it runs `build-connector` only after she says, "Let's just do ServiceTrade."